Before an investment committee memo is drafted, Claude is told to gather 3-5 years of historical financials, the deal terms (price, structure and financing) and due diligence findings of four kinds: commercial, financial, legal and operational. It also needs a company overview and business description, industry/market context, a management assessment, the value creation plan or 100-day plan, and a returns analysis with base, upside and downside cases. These can come from the user or from analysis done earlier in the session. This input list is Step 1 of the ic-memo skill in Anthropic's anthropics/financial-services repository.